**Writing the user turn for Claude on Bedrock in Java and in Go**

A plain-text user turn takes one builder call in Java and two nested helpers in Go when either Anthropic SDK sends a US regional request to Claude Opus 4.6 on Amazon Bedrock's `bedrock-runtime` endpoint. The latest SDK defaults to API version `2026-10-21`, which can cause a 400 error on this model, so the SDK stays on a pinned earlier version. Java uses `addUserMessage` and sends with `client.messages().create`. Go wraps `anthropic.NewTextBlock` in `anthropic.NewUserMessage` and sends with `client.Messages.New`.

```java
MessageCreateParams params = MessageCreateParams.builder()
    .model("us.anthropic.claude-opus-4-6-v1")
    .maxTokens(256)
    .addUserMessage("Hello, world")
    .build();
var message = client.messages().create(params);
```

```go
params := anthropic.MessageNewParams{
	Model:     "us.anthropic.claude-opus-4-6-v1",
	MaxTokens: 256,
	Messages: []anthropic.MessageParam{
		anthropic.NewUserMessage(anthropic.NewTextBlock("Hello, world")),
	},
}
message, _ := client.Messages.New(context.Background(), params)
```